Starting a Claude Code subagent without the usual CLAUDE.md files doesn't keep every instruction file out of its context. Once the subagent handles files inside a folder that has its own `CLAUDE.md`, that file comes in, along with any path-scoped rules matching those files. This holds for the built-in Explore agent, the built-in Plan agent, and subagents defined with `omitClaudeMd`.